**`CLAUDE_CODE_TOOL_MEMORY_LIMIT`**

`CLAUDE_CODE_TOOL_MEMORY_LIMIT` caps the memory available to Bash, PowerShell, and Monitor tool commands in Claude Code on Linux and WSL. It requires v2.1.233 or later, and before v2.1.246 Monitor tool commands ran outside the cap. The value is a size such as `4G`. The cap is shared: every such command in a session counts against the single limit, and none gets a separate allowance. If the commands cannot stay under it, the kernel kills a command.

```bash
export CLAUDE_CODE_TOOL_MEMORY_LIMIT=4G
claude
```